**Q: I get that Claude Code can fire off a command at certain moments, but what do people actually do with that?**

Those commands are called hooks: Claude Code runs them at chosen points in its lifecycle, and they always run. Four uses come up often:

- **Auto-formatting.** A formatter runs after Claude edits a file.
- **Logging.** Every executed command is recorded for compliance.
- **Blocking.** Dangerous operations, such as changing production files, are stopped.
- **Notifications.** You get a message when Claude finishes a task.

The common thread is that each one is a step you want guaranteed. Because a hook is deterministic, the formatting, the log entry, the block or the alert doesn't hinge on Claude choosing to do it.